A warranty-claims sorter has run on `claude-sonnet-4-6` since launch, cleaning up Claude's replies with regular expressions. Its maintainer wants schema-shaped JSON instead and wonders whether a model upgrade has to come first.

It does not. Structured outputs on Claude Platform, which make responses follow a schema, support that model. The full list of supported models is:

- **Fable:** `claude-fable-5-2`, `claude-fable-5-1`, `claude-fable-5`
- **Mythos:** `claude-mythos-5-2`, `claude-mythos-5-1`, `claude-mythos-5`, `claude-mythos-preview`
- **Opus:** `claude-opus-5-6`, `claude-opus-5-5`, `claude-opus-5`, `claude-opus-4-8`, `claude-opus-4-7`, `claude-opus-4-6`, `claude-opus-4-5-20251101`
- **Sonnet:** `claude-sonnet-5-6`, `claude-sonnet-5-5`, `claude-sonnet-5`, `claude-sonnet-4-6`
- **Haiku:** `claude-haiku-5-5`, `claude-haiku-4-5-20251001`

The generation still matters. Claude 5.5 and earlier models, `claude-sonnet-4-6` among them, have separate structured outputs guidance, which the maintainer should follow while staying on that model.